The variance-analysis skill in Anthropic's finance plugin does not fix a dollar amount for materiality thresholds, the limits that decide which variances get investigated and explained. It marks the dollar threshold as organization-specific and says to set it based on the organization's size. For income statement items, the skill cites 0.5%-1% of revenue as common practice.